**The tunnel we should have used already lists two active CAs under Certificates. Does that matter when fixing the ID on our Claude Enterprise MCP tunnel? Setup made our CA.**

It does. A certificate authority (CA) created by setup needs two things on the correct tunnel: room under the tunnel maximums, and a setup token. If an Owner finds two other CAs under **Certificates** that aren't revoked, which is your situation, revoke an unused certificate on that tunnel first to make room. Next, ask the Owner for a setup token for the correct tunnel. On Helm, you then store that token in a Secret named `tunnel-setup`. Installs that supplied their own CA or server certificate follow a separate path instead.